SEP-2567 (created 2026-03-11), which removes sessions from the Model Context Protocol (MCP), leaves one residual gateway case open. Gateways that bridge HTTP to stdio by spawning one subprocess per session need a different correlation key once the session ID is gone. The options it names are routing by authenticated principal, a cookie or a gateway-issued header. The proposal treats the choice as a transport-layer concern and does not define the mechanism.